**Is the credential ID enough to delete a vault credential?**

*I have the ID of the credential I want to delete through the Claude API. I figured I could just pass that one ID and be done. Do I need the vault too?*

You need both. The beta Delete a Credential endpoint of the Claude API takes two path parameters, each a string. The first, `vault_id`, identifies the vault that contains the credential. The second, `credential_id`, is the unique identifier of the credential being deleted. They go into the URL in that order:

```
DELETE /v1/vaults/{vault_id}/credentials/{credential_id}
```

Look up which vault the credential lives in before you build the request, since the vault's identifier comes first in the path.